Denial is not possible for a Connector Request (members' request for a directory connector) that has been approved already and has nobody waiting on it. An organization whose aim is to keep members from asking for that connector again can set a Connector Request Block. The Claude platform's beta Connector Requests API reports this situation with HTTP status 400, `details` typed `BetaConnectorRequestApprovedErrorDetails`, and the error code `connector_request_approved`.